The Managed Agents API is how developers reach the agent toolset on the Claude API and on Claude Platform on AWS. The agent toolset is the set of built-in tools, such as `bash`, `read` and `web_search`, that Claude Managed Agents gives to Claude inside a session. On both of these platforms the status is beta and the model coverage is listed as all models.